**Saw an API error at the tail of a streamed tool runner response, right where I expected a schema-failure stop reason. Are the two connected?**

They can be, through message threads. Wherever message threads are available, the Claude SDK tool runner (beta) uses one by default, with no opt-in from you. A response that doesn't match its schema is rare, and models later than Claude 5.5 can signal it with the stop reason `schema_enforcement_failed`. On a thread, though, some streams finish with an API error in that situation. Code that only inspects the final message's stop reason could therefore miss the case, so handle API errors around the stream too. A thread isn't mandatory: the tool runner can also run without one.